Remedies for an underused Claude advisor tool (beta) come in two forms. One is a system prompt that asks the executor, the model running the loop, to consult; measure the consult rate again after adding it. The other is restoring the executor's effort if lowering it made consultations collapse. The prompt does not always work: on 20 SWE-bench Pro problems, Anthropic's suggested prompt made no clear difference for Claude Sonnet 5.5.